Claude Code reached Cox Communications employees through an enterprise rollout that came before anyone at the company was given access to Chat or Cowork. Head of AI Eric Pace said in Anthropic's June 25, 2026 Q&A that many employees had been building their own agents on other platforms. Once told that Cox also had Claude Code, they rebuilt those workflows in it and started handing the hardest tasks off to richer environments that Claude could help them build.